# Review: moving the gateway named in a Claude Desktop bootstrap response

This review covers a change to a bootstrap server, the HTTPS endpoint that returns each Claude Desktop user's configuration. The settings under review, written as key and value:

```text
Device profile
  bootstrapUrl:            https://config.example.com/bootstrap
  bootstrapOidc:           (not set)

Proposed server response
  inferenceGatewayBaseUrl: https://gateway.example.net
```

**Comment 1: the app will ignore this key.** With no `bootstrapOidc` (device-code or request-headers mode), origin pinning applies, so `inferenceGatewayBaseUrl` must share the `bootstrapUrl` origin. The same rule covers `inferenceVertexBaseUrl`, `inferenceBedrockBaseUrl`, and `inferenceFoundryBaseUrl`, and nothing else. Pinning does not stop a response from choosing the provider, the receiving account, or MCP servers on other hosts, so the server must be protected even in this mode.

**Comment 2: `bootstrapOidc` changes the rule.** Supplying it turns pinning off, because the bootstrap server and gateway are treated as independent hosts that you control. The response could then name `gateway.example.net` or any other HTTPS host, and only the bootstrap server's integrity would decide where inference traffic is sent.

**Comment 3: check devices that set their own connection.** A device's configuration can hold both `bootstrapUrl` and an inference connection. If the server last named a different connection, Claude Desktop 20.24353.0 or later waits at launch for a valid connection from the server. Users can't start sessions during the wait, and scheduled tasks don't run. A different address is one thing that makes connections differ, as are a different provider, region, project, or workspace. A rotated or per-user key can count too, and so can an invalid value in the server's connection. After an invalid value is corrected, users have to restart Claude Desktop.